**No file-only path into Fusion**

A CAD file by itself is not enough for the Claude for Manufacturing plugin to work on it through Fusion: the application has to be open and the document active. This is one item in a list of connector behaviors that break a naive script, each of which has caused a wrong answer or a lost call. The plugin's CAD adapter reference asks that the list be read before any call is made. The behaviors were seen on the live Fusion connector, script feature type, through `fusion_mcp_read` and `fusion_mcp_execute`.